Code contributions are one of the recognized pathways to advancement in SEP-2148, the Model Context Protocol (MCP) Contributor Ladder created on 2026-01-15. The pathway covers three kinds of work: SDK development (TypeScript, Python and others), testing infrastructure, and tooling and developer experience. It sits alongside other recognized pathways, namely specification work, documentation, community building, and quality and security.